An aerial-photography firm wants a pilot's go-ahead before its Claude agent launches a drone. The launch function is served by the Go SDK's session tool runner, on a version installed long ago. The plan is to flip one setting in the agent's definition and ship.

The order matters. In Claude Managed Agents, that setting is the custom tool's `permission_policy`. Setting `auto` or `always_ask` on a tool that an older SDK's session tool runner or environment worker serves is unsafe, because the older SDK can run every call, even a denied one. A drone could take off without the pilot's consent.

Move to the latest SDK first, then change the policy. The latest release holds an `ask` until your code sends its `user.tool_confirmation`. The types for the new fields need that release too. The session tool runners in Python and TypeScript call for the same upgrade.